`POST /v1/organizations/telemetry_destinations` is the Create a Telemetry Destination endpoint of the Claude API, one of the beta organization endpoints. Calling it registers an OpenTelemetry destination for the organization. The response is a `BetaTelemetryDestination` object whose `type` is `"telemetry_destination"` and whose `id` is a unique identifier of the form `tdst_...`.

```
POST /v1/organizations/telemetry_destinations

{
  "endpoint_url": "https://gateway.example.com",
  "workspaces": {"type": "all"}
}
```